**`InvokeModel` + EFS on Bedrock: header or body for each ID?**

Header for the project, body for the profile. On an Enterprise Frontier Safeguards (EFS) request to Claude through `InvokeModel` on Amazon Bedrock, the end customer's project ID travels in the `X-Amzn-Bedrock-ProjectIdentifier` header, and `user_profile_id` sits in the request body. The streaming version of `InvokeModel` uses the same placement.

This also covers the Anthropic SDK, since its `bedrock-runtime` client calls `InvokeModel`. Send that header from the SDK too, and don't rely on the SDK's workspace ID argument, which doesn't name the project. The distinction matters because a request that names no project can be served without EFS and return no error.